**How Canopy tracks progress across a group of issues**

Progress on a group of linked issues is derived from the child issues themselves, summarized in a panel of aggregate stats, and placed on a timeline in the roadmap view, with a color to tell one group from another. The parent that carries all this is the epic, which the specification treats as a special type of issue. Canopy, the JIRA-like project management application in question, is specified in `prompts/canopy/BUILD_PLAN.md` within the archived repository anthropics/riv2025-long-horizon-coding-agent-demo.